Before an application parses JSON or runs a tool from a Claude Opus 5.6 response, it needs to know why the response ended. Running a strict tool call is appropriate only when the stop reason is `tool_use`, and using a structured JSON output is appropriate only when it is `end_turn`. One more case calls for discarding the whole response and sending the request again a limited number of times: a rare schema mismatch, which the Messages API can report as `schema_enforcement_failed`.